**Q: I'm new to the Claude API and have a pile of graphs I want to ask questions about. Do I need to type the data points into a table first?**

No transcription is needed. Give Claude a PDF of the chart or graph together with a text question about it. The Claude Cookbook recipe "Working with charts, graphs, and slide decks" (published March 3, 2024) calls this the best way to pass charts and graphs to Claude, because it takes advantage of Claude's vision capabilities and the PDF support feature, which lets a request include a PDF document. In the recipe's example, which uses `claude-sonnet-5-5`, one user message carries a PDF of Carvana's annual report charts and a question such as "What was CVNA revenue in 2020?", and Claude answers from the revenue graph.